Reviewing his first pull request on the Anthropic SDK for PHP, a volunteer finds no outright bugs but notices that the change adds a public option its description never mentions. He wonders whether that deserves a comment.

REVIEW.md in the anthropics/anthropic-sdk-php repository says it does. A new public name, parameter or option that the PR description does not list is reported as Important, as functional bugs are. Two neighbouring rules apply to the same pull request. If the code violates the repository's `CLAUDE.md`, the reviewer reports that as Important and quotes the rule that was broken. If the PR introduces a feature that can be switched off, and some behavior change still applies while it is off, that is Important too. So he flags the unlisted option, checks the diff against `CLAUDE.md`, and looks at what changes with the feature disabled.